**Two transport rules for streaming in anthropic-sdk-ruby**

To exit `Net::HTTP#read_body` before it finishes, code in the Anthropic Ruby SDK has to use `throw` and `catch`; `break` is the wrong mechanism, per the CLAUDE.md contributor guide. A second rule prevents all of a stream's events from showing up together in a single burst once the response ends. Streaming requests avoid that outcome by sending this header:

```
accept-encoding: identity
```